**Same engineer, two Claude Code sessions, only one in the Compliance API. What's going on?**

*She ran one on her laptop and one as a cloud session. Both session families were queried.*

The laptop session is the one you found. Claude Code sessions that a user runs on their own machine, signed in with a Claude Enterprise account, come back from the Compliance API's local session endpoints.

A Claude Code cloud session, which runs on cloud infrastructure instead of the user's machine, is returned by neither the local nor the remote session endpoints. One exception applies: a cloud session that belongs to a project in the new projects experience. Sessions in that experience are served by the remote session endpoints, and that coverage is in beta.